The `allowedWorkspaceFolders` allowlist in Claude Desktop on third-party (3P) controls which folders users can attach, but listing a folder has further effects. In a task in the Claude tab, Claude can read the listed folders without the user attaching them. In Auto mode, Claude can also change files in those folders, unless the entry's `mode` is `ro` (read-only). The allowlist doesn't limit local MCP servers, which run as the user.